A new `user` turn outside the tool use cycle restarts thinking on the Claude API. The tool use cycle covers Claude's tool request, the returned tool result and Claude's reply to it. When thinking is enabled and a fresh user message follows that completed cycle, Claude generates a new thinking block and continues the conversation from there.